A biotech company's operations analyst has to report separately on how lab researchers and the brand team use Claude, and she has been assuming both sets of numbers have identical columns. In the Claude API's List User Activity endpoint (`GET /v1/organizations/analytics/users`, for Claude Enterprise organizations with a `read:analytics` API key), they are two objects with different fields:

```json
"science_metrics": {
  "delegation_count": 0,
  "distinct_session_count": 0,
  "message_count": 0,
  "remote_compute_job_count": 0,
  "skills_used_count": 0
},
"design_metrics": {
  "distinct_projects_created_count": 0,
  "distinct_projects_used_count": 0,
  "distinct_session_count": 0,
  "message_count": 0
}
```

Only `distinct_session_count` and `message_count` appear in both. Of the two objects, `science_metrics` alone has the delegation, remote compute job and skills counts, and `design_metrics` alone has the two project counts, so her table needs separate columns for each.